A monthly Claude Platform API credit of $200 is double the $100 that the Max plan provides. Among the three plans that Anthropic said in October 2026 would carry monthly API credits, namely Max, Ultra, and Team, the one that receives the $200 monthly amount is Claude Ultra.